Tomás maintains scripts that pull Claude usage and spending figures every night. He heard that the reports they rely on had been superseded, and he worried that the scripts were about to break.

Here is what changed. When Anthropic released the Usage and Cost Analytics API in beta on October 29, 2026, two older sets of reports became legacy: the Usage and Cost API, and the usage and cost report endpoints of the Claude Enterprise Analytics API. Anthropic stated that all of them remain supported, so the reports behind his nightly scripts are still supported. When Tomás decides to move, Anthropic's docs show how to migrate. The new API serves Claude Console and Claude Enterprise organizations through the same endpoints, and its requests need the `analytics-usage-cost-2026-08-24` header.